# Decision guide: repair, replace, or rebuild Claude Code's `~/.claude.json`

**Is this the right file?** `~/.claude.json` stores Claude Code's account details, per-project state, and MCP servers, including those at `user` and `local` scope. Your `settings.json` files and `.mcp.json` are separate from it.

**Does the message say "was empty and no backup holds anything: starting with defaults"?** Then rebuild. The file was blank, its `.backup` copies contain nothing, and Claude Code has started with defaults for that file's contents. Add `user` and `local` scope MCP servers again by running `claude mcp add` from your terminal, redo anything else you had configured there, and sign in if asked. Versions before v2.1.318 described a blank file with no backup as corrupted, so on those releases that wording could mean an empty file.

**Does it say the file is corrupted, with no printed `cp` restore line, or did that line fail to clear the error?** Check what the file contains.

- *Your configuration is still inside:* repair the JSON.
- *It is inside but you can't repair it:* replace the file with another `.claude.json.backup.<timestamp>` from `~/.claude/backups/`, when one is available. The remaining option is renaming it, after which Claude Code finds no `~/.claude.json` and starts with default settings and none of the earlier data.
- *Your configuration is missing from it:* look first for a `.claude.json.corrupted.<timestamp>` file that has it, either in `~/.claude/backups/` or in your home directory. Fix that file's JSON and copy it into place. Next try a `.claude.json.backup.<timestamp>` file the same way.
- *No copy has your configuration:* rename `~/.claude.json` and re-create your MCP servers with `claude mcp add`.